**Where to look for placeholders, connected tools and neighboring Zoom skills**

For unfamiliar placeholders, or to check which tools are connected, the file to consult is `CONNECTORS.md`. For skills close to the task of choosing a Zoom surface to build on, three names are given: `start`, `choose-zoom-approach` and `design-mcp-workflow`. Both pointers appear in the `plan-zoom-product` skill, part of the partner-built Zoom plugin for Claude in the anthropics/knowledge-work-plugins GitHub repository.